# The five options of the browser toolset

The browser toolset in the Anthropic Python SDK, `browser_toolset_20260801`, is one `tools[]` entry that declares a family of member tools such as `navigate` and `left_click`. You use it through `client.beta.messages` with a driver, your subclass of `BetaAbstractBrowserToolset20260801`, and the driver's constructor passes five options to the base class.

**`configs`** switches single members on or off and has the shape `{"<member>": {"enabled": bool}}`. Without it, four members remain off: `file_upload`, `read_console`, `read_network` and `javascript_exec`. Two of these, `javascript_exec` and `file_upload`, cannot be enabled unless a `confirm` is also passed.

**`url_policy`** is a function `(context, url) -> None` that checks the address of each `navigate`. When it is omitted, `navigate` is not checked at all, so pass one before running a driver against anything but a throwaway profile. It sees only the address the model asks for. Redirects, subresources and navigations that a page starts never reach it.

**`file_policy`** takes a `BetaFilePolicy`, such as `BetaLocalFilePolicy`. With none set, uploads are refused and download paths stay hidden. Since `file_upload` lets the page being browsed read files from the browser host, either supply a policy or keep that member off.

**`confirm`** is a `(context) -> bool` callback that is asked before every call. Unset, nothing is asked.

**`tool_configs`** fills in other fields of the `tools[]` entry, and none are sent by default.

```py
browser = MyBrowser(
    backend,
    url_policy=my_url_policy,
    configs={"read_console": {"enabled": True}},
    tool_configs={"cache_control": {"type": "ephemeral"}},
)
```

Here `MyBrowser`, `backend` and `my_url_policy` are your own driver, browser connection and policy. Changing any option means building a new toolset and a new runner. An exception raised by `url_policy`, `file_policy` or `confirm` refuses the call.